**Describing a list of tool calls to Claude**

For Claude to ask for several tools at once through a single tool, it must know how to structure each request: which tool to invoke and what to pass to it. A string field `name` identifies the tool, an object field `arguments` holds its inputs, and these pairs sit in an array called `invocations`. The Claude Academy course "Claude with Google Cloud's Vertex AI" writes this in Python as `batch_tool_schema`, which defines a tool named `batch_tool`.

```python
batch_tool_schema = {
    "name": "batch_tool",
    "description": "Invoke multiple other tool calls simultaneously",
    "input_schema": {
        "type": "object",
        "properties": {
            "invocations": {
                "type": "array",
                "description": "The tool calls to invoke",
                "items": {
                    "type": "object",
                    "properties": {
                        "name": {"type": "string", "description": "The name of the tool to invoke"},
                        "arguments": {"type": "object", "description": "The arguments to pass to the tool"}
                    }
                }
            }
        }
    }
}
```